**Q: Okay, I know the ID of the organization that owns a key in my Managed Agents sandbox. What am I supposed to compare it against?**

Compare it with the ID of the session's organization, which in Claude Managed Agents (beta) is the organization that runs the session. Open the Claude Console at platform.claude.com/settings/organization and find **Organization ID** there.

When the two values differ, another organization owns the key, and the sandbox calls that use it belong on your list of calls to move. The exception is an owner on your trusted organizations list, whose API keys and access tokens work in your sandboxes as your own do. That exception has a limit: a Claude Code routine token from a trusted organization still counts as another organization's key.